When a person wants an email answered or forwarded in Outlook without writing it from scratch, the feature to use is drafting in the Claude for Outlook add-in. The result is not sent: it waits in Outlook's compose pane. Three kinds of message are covered, namely a reply, a reply-all, and a forward. If the person has let Claude learn their voice, the text is written in it.